Having Contact Center scopes in an app's configuration is not the whole check when a token that works for Zoom Phone gets a 401 or invalid token response from Zoom Contact Center endpoints. The scopes need to be confirmed on the active token itself, and the requester's Contact Center admin permissions need to be confirmed in the target account. The partner-built Zoom plugin for Claude recommends both steps under "Token Works for Phone But Contact Center API Returns 401".